`managed-agents-2026-04-01` is the beta header required for dynamic workflows and workflow runs in Claude Managed Agents. Dynamic workflows is the beta feature that lets an agent write a workflow, meaning a program that runs many agents and combines what they return, and a workflow run is the execution of one workflow. The exact header value is:

```
managed-agents-2026-04-01
```